Moving an agent that edits files and runs code from Claude Sonnet 4 to Claude Sonnet 5.6 touches two tools. For code execution, upgrade to `code_execution_20260521`. For the text editor tool, three changes apply: take out the branch that handles the `undo_edit` command, set the tool's name to `str_replace_based_edit_tool`, and switch to the single version that Claude Sonnet 5.6 accepts, `text_editor_20250728`.